Firmware for a line of cash registers is written in a language that has no official Claude SDK, and its maintainer is designing a small struct to hold everything a request might send above the body. She would rather define the fields once than discover them one at a time.

For cURL and raw HTTP, the Claude API documents five request headers:

| Header | Value | Purpose |
| --- | --- | --- |
| `Content-Type` | `application/json` | Required |
| `x-api-key` | The API key | Authentication |
| `anthropic-version` | `2026-10-21` | Required; the API version |
| `anthropic-beta` | Beta feature IDs | Required for beta features |
| `anthropic-workspace-id` | `wrkspc_...` | Required for a key scoped to the whole organization |

Her struct therefore has three fields for a basic message request and two conditional ones. The workspace field also needs a way to be switched off, because Admin API requests refuse that header.